**SDK accumulator helpers for event deltas (Claude Managed Agents, beta)**

An accumulator helper is the utility that every SDK with event delta support provides for building a live preview of an agent's reply. Event deltas stream text early: an `event_start` announces an upcoming `agent.message`, and `event_delta` events carry its fragments. Each fragment names the content block it extends in `delta.index`. The helper takes care of that `index` bookkeeping, so fragments end up in the correct block. In the C# and Go SDKs the field is spelled `Index`. Python's helper is `accumulate_managed_agents_event`.